**`research_agent/`, `chief_of_staff_agent/` and `observability_agent/`**

`research_agent/`, `chief_of_staff_agent/` and `observability_agent/` are the directories that hold the complete implementations of the three agents in the Claude Cookbook's agent SDK tutorial series (as of September 12, 2025). They correspond to Notebook 00 (Research Agent), Notebook 01 (Chief of Staff) and Notebook 02 (Observability Agent) of the series on the Python package `claude_agent_sdk`. The cookbook offers the code as inspiration for integrations into production systems.